A construction-bid startup is filling out a vendor checklist: where can a refused, half-written bid be handed to another model, and under what terms?

The feature is Resumable Messages, and its refusal and fallback handling is in beta everywhere it is offered, under the header `resumption-2026-10-08`:

- Claude API
- Amazon Bedrock, but not in AWS GovCloud
- Amazon Bedrock (bedrock-runtime), through InvokeModel only, not Converse, and not in AWS GovCloud
- Claude Platform on AWS
- Claude Models on Google Cloud, both Anthropic managed and Google managed
- Microsoft Foundry

If the startup calls bedrock-runtime through Converse today, it needs InvokeModel to use the feature. As for terms, the beta is provided under the customer's agreement with Anthropic, such as the Commercial Terms of Service, and the Beta Services section of the Service Specific Terms.